**Q: Rolled out proxy settings to our MCP tunnel (Claude Enterprise, Helm) a minute ago. How do I know it's time to test, and what do I test?**

Wait for the rollout to end and for this list to show no old pod:

```bash
kubectl -n mcp-tunnel get pods -l app.kubernetes.io/component=gateway
```

Then run the tunnel client's `doctor` command, which shows how the client connects to Anthropic, on each pod in the list. Replace `<pod>` with the pod's name:

```bash
kubectl -n mcp-tunnel exec <pod> -c tunnel-client -- \
  /tunnel-client doctor --config /etc/tunnel-client/config/tunnel-client-config.yaml
```

Checking one pod isn't enough, so three listed pods mean three runs. If your install has a name other than `mcp-tunnel`, use that name in both commands.